Ravi operates a Go service that hands coding tasks to Claude agents and watches their sessions. His monitor files every session that goes quiet under "finished" and every failure under "error". He wants to separate declined tasks and repository problems from the rest.

Version 1.77.0 (2026-09-30) of the Anthropic Go SDK added both signals for Managed Agents. Session idle events gained a refusal stop reason and `stop_details`. Session errors gained repository error types.

After upgrading to 1.77.0 or later, Ravi changes two handlers. When a session idle event arrives, his code checks whether the stop reason is a refusal and records `stop_details` with it, rather than marking the task complete. When a session error arrives, his code checks for the repository error types and routes those cases to whoever manages the repositories.